**A user steps away, then sends the next message**

Consider an assistant on Claude Opus 5 or Claude Sonnet 5 whose user goes quiet for a while before replying. The developer wants that next turn to respond as quickly as one that finds the cached prompt still available. Anthropic observed exactly that on both models, with post-pause turns keeping warm-cache latency, when the prompt cache was set to the 1-hour duration.